Two long strings sit in Marisol's notes, `apr_01SvpyRQK3nN6eH9uhRA7n1q` and `capp_011CZkZjLP1cWxj5EtMmdgbq`, and she has forgotten which is which. She is a contractor automating changes to a client's Claude Tag network rules and has to place each one correctly in a URL.

The prefixes settle it. Update Bundle Domain, a beta Claude Tag endpoint in the Claude API, has exactly two path parameters, both strings. `bundle_id` is the Bundle's identifier and begins with `capp_`. `domain_id` identifies the Bundle Domain, meaning the individual network rule inside that Bundle, and begins with `apr_`. The Bundle comes first in the path and the rule comes last:

```
POST /v1/organizations/claude_tag/bundles/capp_011CZkZjLP1cWxj5EtMmdgbq/domains/apr_01SvpyRQK3nN6eH9uhRA7n1q
```

Marisol can have her script check those prefixes before it sends anything, which catches swapped values early.